Editors, producers and developers at a radio network all need access to the agents that prepare show notes, each with different permissions. The developer has started sketching a small proxy that checks company logins and maps departments to privileges, and worries about breaking the nightly scripts that authenticate with a key.

The proxy isn't needed on self-hosted Claude Managed Agents, which offers single sign-on as an optional feature that the hosted service doesn't have. With it, the server accepts tokens from your OpenID Connect identity provider and assigns roles by group. The network's editors and developers can then receive their roles through the groups they belong to in that provider. The nightly scripts can stay as they are, because the server API key keeps working alongside single sign-on.